**What's the checklist for getting off the Claude structured outputs beta?**

It's short. Take the schema out of the `output_format` field and put it in `output_config.format`. The new location needs no beta header, so `structured-outputs-2025-11-13` can go once the schema has moved.

Mind the order when you roll this out. The API's `output_format` field is deprecated, and it works only when the request also carries the `structured-outputs-2025-11-13` beta header. A request that keeps `output_format` but lacks that header gets a 400 error. If some services can't be updated yet, leave the header on them until their schemas are in `output_config.format`.